With one free afternoon, Amara, the technical founder of a tutoring startup, wants to know the fewest steps between an empty account and a hosted agent doing real work.

The design notes in cma-primitives.md, written for the launch-your-agent skill for Claude Code, give this short path through Claude Managed Agents:

```
agent → environment → session → user.define_outcome
```

The agent is a versioned configuration of model, system prompt and tools. The environment is where sessions run, either Anthropic's cloud sandbox or a self-hosted one. A session is one running instance of the agent. The `user.define_outcome` event then starts work toward an outcome, a self-grading stop condition.

The notes say a technical founder can run curl, the `ant` CLI or the SDK directly, and so the skill should "expose it, don't hide it." Amara can install the CLI with `brew install anthropics/tap/ant`.